A theater company's ticketing assistant runs on the Claude API, and its developer is drafting a timeline for bringing the company's own AWS key. Her first line reads "create key," which skips several steps.

Customer-managed encryption keys (CMEK) with AWS KMS have organization-level prerequisites in Claude, and all three must be met before setup:

- CMEK is turned on for the organization.
- The Compliance API is on.
- Anthropic has approved the organization for Access Transparency.

The approval comes from Anthropic, so it belongs on the timeline ahead of any AWS work.

She should also look at the Claude Console sidebar. If it shows **Account managed by AWS**, the standard AWS KMS procedure doesn't apply, and the organization follows the CMEK setup for Claude Platform on AWS instead. Hers shows no such label, so the standard procedure is the right one.